**Decision guide: diagnosing a failing Daily brief run**

This guide covers the Daily brief quickstart, a scheduled Claude Managed Agents deployment in the anthropics/claude-quickstarts repository. Start by producing evidence with `scripts/run.sh` instead of waiting for the schedule. The script prints three things: `session.error` events, the agent's last message and the run records held in the state store. To watch a run as it happens, use `ant beta:sessions connect <id>`.

**Did `ant apply` misread the files?**
- If it plans 3 resources when 5 are expected, look at how `deployment.md` lists the memory stores. They have to be `- path: ./memory_store_x.yaml` entries, not `memory_store_id: ./...`.
- When it cannot tell what kind of resource `vault.yaml` is, either the `type: vault` line is gone or the installed `ant` predates 2.0.

**Is the budget rejected?** The error `400 invalid value for string field amount` calls for a quoted string, counted in cents.

**Does the run fail as it starts?** An `mcp_egress_blocked_error` at that point means that `allow_mcp_servers: true` has disappeared from `environment.yaml`.

**Could a source not be read?** It will appear among the `session.error` events, for instance as `mcp_authentication_failed_error` naming `github`.

**Did Slack return an error?**
- `not_authed` has two possible causes. Either no credential vault is attached, visible as an empty `vault_ids` in `deployment.md` and repaired by running `agents/setup.sh` again, or `slack.com` is missing from the credential's `allowed_hosts`.
- `invalid_auth` points to a wrong token.
- `not_in_channel` is resolved by inviting the bot to the channel.